# Test plan: four cases for a Python computer use loop

These tests target an agent loop for Claude's computer use toolset, `computer_toolset_20260801`, built on Anthropic's simplified Python sample. `TOOLS` declares only the toolset, and the helper `process_tool_calls` runs Claude's computer actions in order and returns their results.

```python
def sampling_loop(model: str, messages: list[MessageParam], max_iterations: int = 10):
    for _ in range(max_iterations):
        response = client.messages.create(
            model=model, max_tokens=4096, messages=messages, tools=TOOLS
        )
        messages.append({"role": "assistant", "content": response.content})
        tool_results = process_tool_calls(response)
        if not tool_results:
            return messages
        messages.append({"role": "user", "content": tool_results})
    return messages
```

**Case 1: a batch, then text.** Stub a reply with three `tool_use` blocks (a batch action), followed by a text-only reply. Expect one `assistant` message per reply, a single `user` message that holds all three results, and a return after the second call, because a reply with no tool requests means completion.

**Case 2: endless requests.** Stub every reply with a tool call. Expect exactly 10 calls to `client.messages.create` with the default `max_iterations`. The cap guards against an infinite loop and the unexpected API costs that could follow.

**Case 3: another tool.** If the application adds the bash or text editor tool, stub a reply that contains only a `bash` call. The sample helper answers computer use member calls and nothing else, so the results are empty and the loop returns as if the task were done. The test passes once those `tool_use` blocks are dispatched in the same pass.

**Case 4: no closing screenshot.** On models that support the toolset, such as `claude-opus-5-6`, Claude typically ends a batch with `screenshot` to observe the outcome before its next move. Stub a batch that ends with `type`. If the application attaches its own screenshots, expect an extra `image` block on the last result, which gives Claude the current screen and saves a round trip.